Not attested (`not_attested`) is a result reserved for manual controls in Security posture, the claude.ai page that compares an organization's Claude settings with Anthropic's recommendations. A manual control, such as `oauth_conditional_access`, is one whose result a person decides because Anthropic cannot read the setting. The person's decision takes the form of an attestation, a recorded statement about the control. When no attestation is in effect on a manual control, Not attested is the result it receives.